**Is opening a live feed a create call?**

Surveyors using a flood-mapping tool watch an AI agent's progress scroll by while it analyzes a site. Reasoning that each live view "makes" a new connection, the developer counted those calls with the ones that start jobs and capped the combined total at 300 per minute. On busy days, the progress panels sit empty while they wait their turn.

In Claude Managed Agents, currently in beta, stream is classified as a read endpoint, in the same group as retrieve and list. Read endpoints are limited to 1,200 requests per minute for each organization. The 300-per-minute limit is for create endpoints, such as those for agents, sessions, and environments.

The fix is to move stream requests to the read counter and track them with retrieve and list calls against 1,200. Organization-level spend limits and usage-tier rate limits still apply.